`oncall-init`, the setup skill in the claude-tag-oncall plugin for @Claude in Slack, should be run from a public channel. Its job is to write a team's section of the oncall memory, the shared notes that every channel reuses. From a private channel that memory is read-only, so setup asks the person to move. The place to say "@Claude set up oncall" is therefore the team's oncall / monitoring channel, provided it is a public one.